To test a history panel, a QA engineer named Sam needs a handful of sample conversations. Their content hardly matters, and Sam would rather not spend tokens on an agent that reads files and loops through many steps.

A single-turn, text-only run of the Python Claude Agent SDK fits. The Claude Cookbook tutorial "Building a session browser" (published March 30, 2026) configures it this way:

```python
from pathlib import Path
from claude_agent_sdk import ClaudeAgentOptions

MODEL = "claude-haiku-5-5"
DEMO_DIR = str(Path("session_browser_demo").resolve())

opts = ClaudeAgentOptions(
    model=MODEL,
    cwd=DEMO_DIR,
    max_turns=1,
    allowed_tools=[],
    setting_sources=[],
    permission_mode="default",
)
```

`max_turns=1` caps the run at one turn, and `allowed_tools=[]` makes it text-only with no tool loop. Together they keep token usage minimal. `setting_sources=[]` skips user and project settings, and `cwd` files the transcript under the demo directory. Sam creates that directory, then passes `opts` to `query()` once per sample prompt.